**Worked example: a course seller uses the ClickFunnels connector**

Consider a person who sells an online course through ClickFunnels and holds team admin access, the level that connecting the account to Claude requires. After adding the ClickFunnels connector, the seller spends a morning working through a short list in conversation with Claude.

The first request is to look up a contact who has written in with a question. The second is to review recent store orders, and the third is to check funnel performance. Next the seller asks Claude to update some course content, then to help manage form submissions, and finally to draft an email campaign. All six are tasks that the connector's listing names as things a user can ask Claude to do.

To carry out work like this, Claude has eleven tools available from the connector: `create`, `current_workspace`, `describe_category`, `destroy`, `fetch`, `list`, `list_workspaces`, `read_action`, `switch_workspace`, `take_action` and `update`.

The requests differ in their effect on the account. Looking up a contact, reviewing orders and checking performance involve reading data, while updating course content changes a record. That update, like every write action made through the connector, is performed through the ClickFunnels V2 API under the seller's own permissions.